Consecutive mid-conversation system messages, that is, adjacent `role: "system"` entries in the `messages` array of the Claude Messages API, are judged as one group. If any member carries content (`text`, `tool_addition`, or `tool_removal` blocks), the placement rules cover the whole group. The group then cannot come first, must directly follow a `user` turn or an `assistant` turn ending in a server tool result, must precede an `assistant` turn or end the array, and cannot separate a `tool_use` block from its `tool_result`. The feature works on select Claude models.